**Q: Agent's created, environment's created, vault's filled. What does the session call look like in Go when MCP is involved?**

A `client.Beta.Sessions.New` call for Claude Managed Agents (beta) can bring everything together with four fields of `anthropic.BetaSessionNewParams`:

```go
session, err := client.Beta.Sessions.New(ctx, anthropic.BetaSessionNewParams{
    Agent: anthropic.BetaSessionNewParamsAgentUnion{
        OfString: anthropic.String(agent.ID),
    },
    EnvironmentID: environment.ID,
    VaultIDs:      []string{vault.ID},
    AsyncTools: anthropic.BetaManagedAgentsSessionAsyncToolsParamsUnion{
        OfEnabled: &anthropic.BetaManagedAgentsSessionAsyncToolsEnabledParams{},
    },
})
```

`Agent` names the agent to run, which must already exist. `EnvironmentID` takes the ID of the environment you created. `VaultIDs` lists the vaults holding credentials for the MCP server URLs that the agent declared. `AsyncTools`, with its `OfEnabled` variant set, enables async tools for this session. The MCP servers are not repeated here, since the agent already declares them.